`featureops` is one of the two skills in the Unleash Feature Flags plugin for Claude Code. It manages feature flags with Unleash, and its description names five jobs. The skill evaluates whether a code change needs a flag, creates flags with consistent naming, wraps code behind flags, plans progressive rollouts, and cleans up stale flags.